**Some of our Vertex AI users get a consent prompt in Claude Desktop for the Google Cloud project and others never do. What's the difference between them?**

It depends on who set up the bootstrap URL, the address that serves remote configuration. Claude Desktop v1.40609.0 (2026-08-27) made `inferenceVertexProjectId` and `inferenceVertexWorkforceUserProject` require the user's consent (`consentRequired`) when they arrive from a bootstrap URL that the user configured themselves. A bootstrap URL set by device management never prompts, and neither does one covered by `trustBootstrapDelivery: true`.

The same release specified a format for both keys. Each value must match the Google Cloud project format `^[a-z0-9][a-z0-9.:-]*$`, so it starts with a lowercase letter or digit and continues with lowercase letters, digits, dots, colons or hyphens.